**Is there any raw HTTP request to the Claude API where all five documented headers are needed at once?**

Yes, when three conditions hold together: the request uses a beta feature, its key is scoped to the whole organization, and it is not an Admin API request. The beta feature brings in `anthropic-beta`, and the key's scope brings in `anthropic-workspace-id`. A Messages call using the refusal fallbacks beta on `claude-fable-5-2` with such a key would carry:

```bash
-H "Content-Type: application/json" \
-H "x-api-key: $ANTHROPIC_API_KEY" \
-H "anthropic-version: 2026-10-21" \
-H "anthropic-beta: server-side-fallback-2026-07-01" \
-H "anthropic-workspace-id: wrkspc_..."
```

The third condition exists because Admin API requests refuse `anthropic-workspace-id`, whatever the key's scope. Swap in the beta feature ID that matches your feature and your full workspace ID.